Tomás, an IT administrator at a design agency, has a private GitHub repository full of instructions for Claude and wants his organization to stay current with it without manual uploads.

For Claude Tag, he registers the repository as a plugin marketplace, which is a repository listing plugins that bundle skills. If the repository is on github.com, the GitHub connector must be enabled for the organization. The steps are:

1. Open **Organization settings > Plugins & skills**, click **Add**, and choose **Sync from GitHub**.
2. If organization settings list **Policy** as its own page, open **Plugins** instead, click **Add plugins**, and choose **Sync from GitHub**.
3. Select the repository, make sure **Sync automatically** is on, and click **Create**.